Six of the eight listed platforms is the preserved thinking reach of two Claude models. Preserved thinking governs whether reasoning returned from a previous turn can be read again. The two gaps are Microsoft Foundry (hosted on Azure) and Amazon Bedrock, while the sibling offerings, Microsoft Foundry (hosted on Anthropic) and Amazon Bedrock (bedrock-runtime), do include the pair. So do the Claude API, Claude Platform on AWS, and both Google Cloud offerings. The pair is Claude Opus 5.6 and Claude Fable 5.2.